**Keeping less than 8 MiB per tool result**

Agents that call verbose tools can leave as much as 8 MiB per result stored on a self-hosted Claude Managed Agents server, even though the model might read only part of a long result. These tools come from Model Context Protocol (MCP) servers, which connect agents to systems such as an issue tracker. An operator who wants the server to keep a smaller amount can change one value in the MCP server settings: lower `mcp.max_result_bytes`.